A developer who wants to receive a Claude response piece by piece, for example to show text on screen as it arrives, can ask the Messages API to deliver it over server-sent events (SSE). Text, tool use, and thinking all come through as incremental deltas in that mode. The switch for this behavior is one field in the request that creates the Message: `"stream": true`.